**Q: I counted 16 tools on the Lumin plugin's page in the Claude marketplace. Is that right, and which ones aren't about templates, signature requests or agreements?**

Your count is correct: the Lumin plugin for Claude lists 16 tools. Five of them fall outside the template, signature-request and agreement groups. Two concern the account and workspace, namely `get_lumin_user_information` and `get_workspace_info`. The other three deal with files and documents: `upload_file_to_lumin`, `lumin_markdown2pdf` and `search_lumin_documents`. The remaining eleven tools have "template", "signature_request" or "agreement" in their names. Note that the naming isn't uniform. Some names begin with `lumin_`, some have `lumin` in the middle or at the end, and `get_workspace_info` doesn't contain it at all.